# Glossary: claims and issuer fields in self-hosted Claude Managed Agents sign-in

A self-hosted Claude Managed Agents server accepts tokens from the OpenID Connect issuers listed under `auth.issuers`. A claim is a named value inside a token. The terms below pair each claim with the issuer field that governs it.

**`iss` and `issuer_url`.** The required `issuer_url` holds the issuer's URL, spelled exactly as its tokens carry it in `iss`.

**`aud` and `audiences`.** The required `audiences` field gives the values that `aud` can carry. Listing an application's client ID admits tokens that the application already holds. The server accepts such a token from whoever presents it, so list the ID only when those tokens go nowhere else.

**`sub` and `subject_claim`.** The caller's identity comes from `sub` unless `subject_claim` names another claim.

**`groups` and `groups_claim`.** Group membership comes from `groups` unless `groups_claim` says otherwise.

**JSON Pointer.** In `subject_claim` or `groups_claim`, a name with a leading `/` is a JSON Pointer that reaches into nested claims.

**`stable_subject`.** This field defaults to `false` and applies only when `subject_claim` is neither `sub` nor `oid`. The value `true` is the operator's statement that the provider never changes a person's value of that claim and never passes it to someone else. The server does not check the statement.

**`actor_sub` and `actor_iss`.** These claims belong to agent tokens, which the server signs for its agent identity feature. They are omitted when `stable_subject` applies and is `false`.

**`name`.** This required field corresponds to no claim. It labels the issuer in log lines, and the server also records it as part of the creator of each resource.